A schoolteacher keeps her shares in one app, her longer-term savings with a second firm and her everyday money with a third, and she wonders whether any company puts all of this behind a single login. etoro describes that arrangement. It is a multi-asset social trading and investing platform, built to open up the global markets, and millions of people across 75 countries use it. With one etoro account, customers get access to four kinds of service: trading, investing, wealth management, and neo-banking. Anthropic's customer case study on etoro lists the company as large, in the financial services industry, and located in EMEA. The product it names for etoro is Claude Code, which etoro's engineers worked through when they rebuilt the company's mobile app in 2026.